Priya runs infrastructure for a logistics startup whose cloud footprint lives entirely on Google Cloud. Her team wants Anthropic to write inference data to a bucket they own, and she wants that arrangement declared in Terraform. The example she has seen describes an AWS bucket, so she needs the Google equivalent.

The Anthropic Terraform provider, which is in public beta, handles this through the `anthropic_beta_external_storage` resource, a storage bucket in the organization's own cloud account. Its `provider_config.gcp` block describes a Google Cloud Storage bucket with three string attributes, each marked optional in the schema: `bucket_name`, `project_number` and `region`.

```terraform
resource "anthropic_beta_external_storage" "example_beta_external_storage" {
  provider_config = {
    gcp = {
      bucket_name    = "acme-safety-retention"
      project_number = "<project_number>"
      region         = "us-east5"
    }
  }
}
```

Priya should settle these values first, because `provider_config` cannot be updated in place; changing it destroys and re-creates the resource.